**Single-report categories in the TRES Finance catalog**

Four reports in the tres-report-create skill's TRES Finance catalog use the same value for `exportFormat` and `entitiesType`: Historical Balance Format uses HISTORICAL_BALANCE, Staking Rewards & Positions uses STAKING_DATA, Audit Trail / Log uses AUDIT_LOG, and Login History uses LOGIN_HISTORY. Cost Basis Inventory differs, with `exportFormat` COST_BASIS_INVENTORY and `entitiesType` BALANCE. It needs special handling: it is triggered via `transaction` with exactly one asset-class id in `children_Asset_AssetClass_In`.